**Sending non-ASCII or whitespace-padded values in MCP headers**

HTTP header field values, per RFC 9110, must consist of visible ASCII characters (0x21-0x7E), the space (0x20) and the horizontal tab (0x09). A tool argument mirrored into a header may not be safe as plain ASCII: it might hold a control character, non-ASCII text, or whitespace at its start or end. A Model Context Protocol (MCP) client on Streamable HTTP (protocol version 2026-07-28) MUST then take the UTF-8 representation, encode it as Base64 and wrap it in markers. The resulting header has the form `Mcp-Param-{Name}: =?base64?{Base64EncodedValue}?=`.